`span.outcome_evaluation_end.result` reports how a Claude Managed Agents outcome evaluation, the grading of an agent's work against a rubric, turned out. It takes one of five values. `satisfied` sends the session to idle, and `needs_revision` starts a new cycle. `max_iterations_reached` gives one final acknowledgment turn with no further evaluation before the session idles. `failed` means the rubric is fundamentally mismatched, and the session goes idle. The fifth value is `interrupted`. A client checks status by streaming `span.outcome_evaluation_end`, or by polling `GET /v1/sessions/:id` and reading `outcome_evaluations[].result`.